`ANTHROPIC_PROFILE` set to a nonexistent profile (a saved Claude API login) is handled differently across versions of the Anthropic CLI. From `ant` 2.17.0 it is an error, unless `ANTHROPIC_API_KEY` or `ANTHROPIC_AUTH_TOKEN` is set. Before 2.17.0, `ant` skips the profile with no note and doesn't try the active one. On those versions, when no key, token, federation or platform settings are present, the request goes out with no credential.